**Briefing for Team Leads: Access and Non-Finance Tools in the Hive Plugin for Claude**

*Access.* According to its listing in the Claude marketplace, the Hive plugin authenticates through the user's Hive account. The same listing says that Hive respects the permissions already in place in the user's workspace.

*Account and project tools.* Tools are the named operations that the plugin makes available to Claude. Two listed tools concern accounts: `accountActivityFeed` and `accountManagementStatus`. Three concern projects: `addProjectOwner`, `addProjectBudget` and `addStatusToProjectView`.

*Campaign tools.* The plugin lists three tools named for adding columns to campaigns. They are `addCampaignResearchColumn`, `addCampaignDeckColumn` and `addCampaignCrmColumn`, where CRM refers to customer relationship management.

*Comments and reactions.* A comment tool, `addCreatorComment`, appears alongside two reaction tools. One is `addPostReaction` and the other is `addPostCommentReaction`.

*Remaining tools.* Five more names do not fall under those headings. `addActionActualTime` refers to actual time on an action, `addDashboardTab` to dashboard tabs, and `addFilesToFileLibrary` to the file library. `activateSequenceVersion` names a sequence version, and `aggregateRecords` names records in general.

*Limits of this briefing.* The headings here are based on tool names, because the marketplace listing presents the tools alphabetically and without descriptions.